`customer_type` and `subscription_type` are two dimension fields on Claude Code Analytics API records. `customer_type` gives the type of customer account and is either `api` or `subscription`. `subscription_type` gives the subscription type reported with the usage: `enterprise`, `team`, or `null` when there is none. Whatever these fields contain, a record covers only usage authenticated against your Claude Console organization.

```json
"customer_type": "api",
"subscription_type": null
```